# Glossary of messages printed or returned by the Claude orchestration example

Anthropic's Python example of an orchestration mode on the Claude API runs subtasks as subagents (nested agent loops) and saves finished results in a journal, a local JSON file. Its fixed strings fall into three groups by destination.

## Written to stderr

- `[journal] cache hit for` plus 12 characters: those characters open the key, `hashlib.sha256(prompt.encode()).hexdigest()`. This exact prompt text was recorded earlier, so the stored result came back and `compute()` never ran.
- `[journal] write failed:` plus an error: saving raised `OSError`. The computed result is returned anyway.

Reading problems print nothing. If the file cannot be opened (`OSError`) or parsed (`json.JSONDecodeError`), `_load_journal` supplies an empty dict.

## Placed in a `tool_result` block

The loop routes each `tool_use` block on `block.name` and wraps the output like this:

```python
{
    "type": "tool_result",
    "tool_use_id": block.id,
    "content": output,
    "is_error": is_error,
}
```

- `Findings recorded.`: the output for `report_findings`.
- `unknown tool: <name>`: an error for any name other than `report_findings` or `bash`.

Calls to `bash` go to `handle_bash_block`, which runs commands without a sandbox. All results from a turn travel in one user message, and they are sent only when no report was filed.

## Returned by `run_subagent`

- Indented JSON: the input of a `report_findings` call.
- Plain text: the joined text blocks, returned when `stop_reason` is neither `tool_use` nor `pause_turn`.
- `(warning: subagent response was truncated at max_tokens)`: a suffix on that plain text when `stop_reason` is `max_tokens`. What precedes it is partial.
- `(subagent hit the turn limit before finishing)`: the loop used all `MAX_SUBAGENT_TURNS` iterations.